Claude Code cloud sessions, which cover web and mobile sessions and cloud sessions started from the Desktop app, run on Anthropic-managed VMs by default. MDM policies and managed settings files deployed to a user's device do not reach those VMs. To restrict model selection there, an administrator delivers the `availableModels` allowlist through server-managed settings from the admin console. That route has two gaps: server-managed settings are not delivered to Claude Tag sessions, nor to sessions on a self-hosted runner that uses Amazon Bedrock or Google Cloud's Agent Platform.